To stop claude.ai's Security posture page from showing results to anyone in the organization, look along the page's header row to its end, open the actions menu there, and select **Turn off Security Center**. Consider API callers first, because the Compliance API's Security posture endpoint answers 404 for the organization until the page is turned on. In the meantime, members with access to the page see the message **Security Center is off** and no results.